**Q: Agent view lists my session as stopped, yet Claude Code won't open it and says it's running somewhere else. Why would a stopped session be off limits?**

The row is stopped, but its saved conversation is in use. When you open a stopped session's row in Claude Code's agent view and another live Claude Code process on the same machine already has that conversation open, Claude Code refuses to start a second process that would write to the same transcript. You see one of two messages, depending on what holds the conversation:

```text
Can't open — this session is running in another terminal
This conversation is already open in another running Claude session — use that one, or close it and try again
```

Either continue in the process that holds it, or end that process and try again.